A developer looking for the startup and authentication modules of Zoom's Electron Meeting SDK will find three files listed together in the Zoom plugin for Claude (anthropics/knowledge-work-plugins on GitHub): `module-zoom_electron_sdk.md`, `module-zoom_auth.md` and `module-zoom_meeting.md`. Each file name is the module name with `module-` in front and `.md` after, so the modules are `zoom_electron_sdk`, `zoom_auth` and `zoom_meeting`. The plugin's module map files these three under the heading "Bootstrap and auth".